Lucía heads customer support for a scheduling app. Complaints arrive through Intercom, while feature requests collect on a Canny board, and she wants to know where these tools fit in the product team's AI assistant.

The product team works with the product-management plugin from Anthropic's knowledge-work-plugins repository. Both of her tools belong to its `~~user feedback` category, where the placeholder means whatever feedback tool the user connects. The plugin includes an Intercom MCP server, which is the connector to that tool. Productboard, Canny and UserVoice are listed as other options.

Intercom is therefore the included choice, and Canny is a named alternative that Lucía's team would connect through an MCP server. The plugin describes its workflows in terms of categories instead of specific products, so any MCP server in the user feedback category works.